Some of the maintenance logs at a hotel chain are so vague that even the staff can't say what the main fault was. The developer testing Claude's fault summaries has a second model mark each one right or wrong, and it hands back one of those two marks on the vague logs too.

His LLM judge, the model doing the checking, lacks a way out. Its decision on one answer is the verdict, and the verdict value that matters most is `unknown`, which lets the judge say it can't tell. Without it, the judge has to guess between `correct` and `incorrect` whenever it isn't sure. He should add the value to the JSON schema he sends for structured outputs, so that the `verdict` field allows `correct`, `incorrect`, or `unknown`, as it does in Claude Academy's Meridian example eval.